**Q: A scheduled deployment on our self-hosted Claude Managed Agents install isn't starting sessions, and I've already gone through its runs. No errors anywhere. What's left to check?**

Two causes leave no error in the runs.

The first is availability. If your servers were busy or down, the result is late and skipped runs, so compare the missing sessions with periods of load or downtime.

The second is how the server handles authorization. Schedules don't run at all on a self-hosted Claude Managed Agents server that uses your own authorization service. If that describes your setup, it explains why the scheduled deployment starts nothing.